Sofia, a product manager, doubts that her developers should spend time rewording a single sentence in a Claude API prompt. She asks for evidence that so small an edit can change anything measurable.

The meal plan example in Anthropic's "Building with the Claude API" course supplies a number. The original prompt opened with the question "What should this person eat?" It was rewritten to be clear and direct, meaning a plainly worded instruction that starts with an action verb: "Generate a one-day meal plan for an athlete that meets their dietary restrictions." Restructuring only that opening line raised the evaluation score, the measure of the prompt's performance in that example, from 2.32 to 3.92. Those figures belong to the course's meal plan example, where they are described as a substantial improvement.